**Q: I leave my laptop open overnight so my Claude Cowork scheduled task fires in the morning. That's required, right?**

Usually not. Scheduled tasks in Claude Cowork run remotely, using your connectors and the files saved to your Claude account, so they keep to their cadence even when your computer is asleep or the Claude Desktop app is closed. The exception is a task for which you picked a folder for Claude to work in. Picking a folder turns on **Require this computer**, and that task runs only while your computer is awake and Claude Desktop is open. If your morning task has no folder selected, you can close the laptop.